A paralegal named Dolores receives an AI-drafted launch memo. One line gives the date a rule takes effect, and another points to a particular lettered subsection. She needs to know how far to trust each.

The launch-review skill in the product-legal plugin of Anthropic's claude-for-legal repository tells Claude to tag these two model-knowledge citations differently.

`[verify]` marks citations that are real but should be checked: specific implementing regulations, agency guidance, enforcement actions, case holdings, thresholds, effective dates and post-2023 amendments. The effective date belongs here.

`[verify-pinpoint]` marks pinpoint citations, meaning specific subsection letters, volume/page numbers and paragraph numbers. According to the skill, these carry the highest fabrication risk and should always be verified against a primary source. The lettered subsection belongs in this tier, so Dolores should open the primary text and confirm it there.